Sunita's on-call phone buzzes whenever a Claude model call in Outlook fails. Many of those alerts turn out to be people changing their minds or closing the side panel.

She can separate those cases in the Claude for M365 traces that reach her custom OpenTelemetry collector, a capability for Claude Enterprise organizations and direct-provider deployments on Amazon Bedrock, Google Cloud Vertex AI, Microsoft Foundry, or an LLM gateway. When a model call of the main conversation fails, its `agent.stream` span sets `error.name` to the exception class name.

`APIUserAbortError` means the user stopped the call. `Aborted` means the add-in abandoned the call, for one of three reasons: to retry it, because the conversation was reset, or because the task pane closed or reloaded. Sunita can leave those two values out of her alert rule and keep paging on the others.